`BetaWorkspaceRateLimitValue` and `BetaWorkspaceRateLimitUpdateValue` are two objects defined in the Claude API's beta workspace rate limits reference. They appear there alongside `BetaWorkspaceRateLimitType`, the rate limiter type. The same reference documents the List Workspace Rate Limits and Set Workspace Rate Limits endpoints. The three definitions are:

```
BetaWorkspaceRateLimitType
BetaWorkspaceRateLimitUpdateValue object
BetaWorkspaceRateLimitValue object
```